Anthropic's AI for Science Program gives free API credits to researchers who work on high-impact scientific projects. It serves people in academia and at nonprofit organizations whose research topics Anthropic considers high priority, and it places particular weight on biology and life sciences applications. The credits cover API use of Anthropic's standard suite of Claude models. Researchers must apply for the credits, and not every submission is approved.